**Q&A: the `/thesis` command in Anthropic's equity-research plugin (anthropics/financial-services)**

*Is there a slash command in Anthropic's financial-services repo for writing up why I hold a stock?*

Yes. The equity-research vertical plugin in the GitHub repository anthropics/financial-services includes the `/thesis` slash command, defined in `plugins/vertical-plugins/equity-research/commands/thesis.md`. Its description is "Create or update an investment thesis", so it covers both a first write-up and later revisions. The argument it takes is a company ticker, as the file's front matter shows:

```
---
description: Create or update an investment thesis
argument-hint: "[company ticker]"
---
```

Vertical plugins in that repository bundle skills, slash commands and data connectors by financial-services vertical, and this command belongs to the equity-research bundle. The repository's README warns that nothing in it constitutes investment, legal, tax, or accounting advice.

*I've been poking around the equity-research plugin in anthropics/financial-services, and my impression is that `/thesis` only starts brand-new theses from scratch. Have I got that right?*

No, it handles existing theses as well. The `/thesis` command in the equity-research plugin tells Claude to load a skill called `thesis-tracker`, and the purpose it gives for loading that skill has two parts: creating a new investment thesis, or updating one that already exists with new data points. The instruction in `plugins/vertical-plugins/equity-research/commands/thesis.md` reads: "Load the `thesis-tracker` skill to create a new thesis or update an existing one with new data points." An analyst who has fresh data on a company already under coverage can therefore use the same command that produced the original thesis. According to the repository's README, its agents draft analyst work product for review by a qualified professional.

*Running `/thesis` with no ticker: Claude asks me which name, correct?*

Correct. The equity-research `/thesis` command in Anthropic's anthropics/financial-services repository, which creates or updates an investment thesis, gives Claude a rule for each case. When a company ticker comes with the command, Claude is told to use that ticker. When none is supplied, Claude is told to ask the user which position to review. The wording in the command file is: "If a ticker is provided, use it. Otherwise ask the user which position to review." The argument hint `"[company ticker]"` signals what input the command expects, but leaving it out is a case the instructions already cover, with a question back to the user.